**Mapping the first group to an Anthropic-managed seat tier**

The first time a group is mapped to an Anthropic-managed seat tier in Claude for Government, people who already sit on that tier but belong to no mapped group may end up on another tier. Admins are told about this risk before they proceed. Release 2026.11.04.1 put the warning into the Admin Console's confirmation for adding a group mapping.